"Where do I register for disconnect events?" asks the engineer behind a volunteer-scheduling tool. She has written a handler that should run the moment someone detaches the tool from their Claude account, and it has nothing to listen to.

No such message arrives. With Sign in with Claude (beta), Anthropic doesn't notify an app when a user's sign-in connection ends. That connection is the lasting link, created when the user approves offline access, that lets the app get new ID tokens without another sign-in.

The ending shows up when the tool next refreshes that volunteer's tokens and gets `invalid_grant`, so her logic belongs in the refresh error path. There the tool treats the volunteer as signed out and sends them to sign in again with offline access. An expired or replaced refresh token produces the same error, so the handler can't assume a deliberate disconnect.